# Code review: a Claude Code plugin inventory script

The submitted script reports on Claude Code plugins, using `jq` to read JSON:

```bash
claude plugin list --available --data-size > report.txt
claude plugin list --json --available | jq '.[].id'
claude plugin list --json | jq '.[].dataDirSize.human'
```

**Line 1.** `claude plugin list` prints installed plugins with version, scope, and status, but `--available` and `--data-size` have no effect without `--json`. The report contains only the ordinary list.

**Line 2.** The shape is wrong. Plain `--json` gives an array, while `--json --available` gives one object. Its `installed` field holds the installed-plugin objects. Its `available` field holds marketplace plugins that aren't installed or are installed only for other projects, identified by `pluginId` in the form `name@marketplace`.

**Line 3.** `dataDirSize` appears only with `--data-size`, only for marketplace installs, and not when the saved data directory is missing or empty. A directory that exists but couldn't be measured is marked `dataDirUnreadable: true`. Only `id`, `version`, `scope`, and `enabled` are on every installation object, so treat the rest as optional.

```bash
claude plugin list --json --available | jq '.installed[].id, .available[].pluginId'
claude plugin list --json --data-size | jq '.[] | {id, dataDirSize, dataDirUnreadable}'
```

**Exit code.** If you later name one plugin, as in `--data-size formatter@my-marketplace`, a name with no install record prints `--data-size names a plugin that is not installed` and exits `1` with no list.

**Labelling.** An `available` entry may already be installed elsewhere. On Claude Code v2.1.349 or later, `onlyInOtherProjects` is `true` for those entries. It comes with `notInSettings`, which is `true` when no settings applying in this project turn the plugin on or off, and otherwise `false`.